**Sorting a Fleet of Repositories Before an `anthropic` Python SDK Upgrade**

A platform team with many repositories that call the Claude API rarely finds them all in the same state. Four examples show how the starting point changes the work for the `anthropic` Python package.

| Repository | Starting state | Work |
|---|---|---|
| `ticket-router` | Declares 0.x, runs Python 3.9 | Raise Python, bump the dependency, fix code |
| `summarizer` | Already on 1.x | Clean up call sites only |
| `ops-scripts` | No manifest names `anthropic` | Fix code, supply an install command |
| `chat-gateway` | Owners asked for 2.x | Different migration |

**`ticket-router`** cannot use SDK 1.x on its current interpreter, because 1.x requires Python 3.10 or newer.

**`summarizer`** skips the dependency bump entirely. What is left of the 0.x to 1.x upgrade is tidying the call sites, the places where its code uses the SDK.

**`ops-scripts`** is a bare directory of scripts. Nobody should add a manifest just for this upgrade. The code gets updated, and the report carries the command that installs 1.x. A repository that receives `anthropic` only as a transitive dependency, through some other package, is handled the same way.

**`chat-gateway`** belongs in another queue. The 0.x to 1.x upgrade stops at 1.x and keeps the project on API version `2023-06-01`. Reaching 2.x is a separate job, run as an API version migration to `2026-10-21`.